The reach of a `failed` `tool_result` ends at the conversation. With async tools on the Claude Messages API, an application answers a slow call with `status: "running"` and can later close it early by putting a result with `status: "failed"` in `messages`. Claude learns from that block that the call has ended. The test run, build or remote job behind the call is unaffected, and the application has to stop it in its own code.